**How do I enable the new Claude layout, or tell if I already have it?**

I looked through settings for a toggle and found nothing.

**Answer:** Look in the account menu instead. Click your initials or name in the lower left corner of Claude on the web or Claude Desktop. If the menu shows "Back to the old look," you already have the new look. If it shows "Try the new look," select that to turn it on. When "Try the new look" isn't offered, there is nothing for you to switch on. The redesign is in beta and reaching Free, Pro, Max, and Ultra accounts gradually, and it isn't offered on Team or Enterprise plans.